Archiving is a group of three Zoom Whiteboard API endpoints, all using read scopes. According to the granular OAuth scopes reference in the Zoom plugin, part of Anthropic's knowledge-work-plugins repository, `whiteboard:read:list_sessions` lists whiteboard sessions, `whiteboard:read:session` lists session activities and `whiteboard:read:archived_file` downloads an activity file. Each scope is additionally listed with an `:admin` suffix, for instance `whiteboard:read:archived_file:admin`.